**I POSTed a message to the example two-way Claude Code channel with curl and only got "ok" back. Shouldn't Claude's answer be in that response?**

No. A channel is an MCP server that pushes events into a Claude Code session, and the POST only forwards your message. The two-way `webhook.ts` example (TypeScript, Bun) writes Claude's replies to Server-Sent Events (SSE) listeners on `GET /events`. Open a second terminal and watch them arrive live:

```bash
curl -N localhost:8788/events
```

That route answers with a stream and these headers:

```ts
headers: { 'Content-Type': 'text/event-stream', 'Cache-Control': 'no-cache' },
```

The SSE broadcast exists for local testing. A real chat bridge would POST each reply to its chat platform instead. Keep in mind that channels are in research preview and need explicit enablement in Team and Enterprise organizations.